AI figures in the descriptions of several destinations for Claude OpenTelemetry traces, and two of them differ in how they use the word. In one, AI powers the product, which covers observability and security: that is Datadog. In the other, observability is built for the age of AI: that is Dynatrace. Records of Messages API requests, tool uses and Managed Agents sessions can be sent to either partner with OTLP, the OpenTelemetry Protocol.